`inference.project_id` names the Google Cloud project in which a self-hosted Claude Managed Agents server makes its model calls. It applies only when `inference.provider` is `vertex`, has no default, and maps to the environment variable `CMA_INFERENCE__PROJECT_ID`. You must set it unless the server's Google credential already names a project.